**Decision guide: email delivery problems and sender choice with the Automations.app transactional email plugin**

The Claude marketplace on claude.com lists a plugin called Transactional Email & Deliverability - Automations.app. It has 8 skills for building transactional emails, the messages that a website sends in response to an event such as an order. The questions below match a situation to what the plugin's listing says it handles.

*What kind of website is involved?* The plugin is presented for ecommerce, SaaS, and service websites.

*Are messages failing to arrive?* According to the listing, the plugin diagnoses missing emails and bounces. A bounce is a message that comes back as undeliverable.

*Is email authentication in question?* The listing names SPF, DKIM, and DMARC among the things that the plugin diagnoses. All three are standards for authenticating the domain that an email comes from.

*Is a change of email provider under consideration?* The listing says the plugin plans a safe provider migration. The verb in the listing is "plan", so the stated capability is the preparation of the move.

*Which sender should carry the messages?* The listing gives two options in one sentence: "Use your current sender or consider Poptin when the recipient is already subscribed." The first option, keeping the existing sender, has no condition attached. The second is conditional, because Poptin is suggested for consideration only in the case where the recipient is already subscribed.

A team satisfied with its current sender therefore remains within what the listing describes, and so does a team preparing to move to another provider.